A network-monitoring vendor ships one Python codebase to customers who reach Claude through different clouds. On the Claude API, a declined `claude-fable-5-2` request is picked up by a backup model automatically, and the vendor wants that behavior in every deployment.

The Claude API version relies on the beta `fallbacks` parameter, for example `fallbacks=[{"model": "claude-opus-4-8"}]` with the beta `server-side-fallback-2026-07-01`. The server re-runs the refused request on the named model inside the same call. That parameter is unavailable on Amazon Bedrock, Vertex AI and Microsoft Foundry, and Claude Platform on AWS is not listed as supporting it.

For those four platforms, the fallback moves to the client side: register `BetaRefusalFallbackMiddleware` on the SDK client instead of sending `fallbacks`. The codebase then has two paths, the server-side parameter for the Claude API and the middleware for the cloud deployments.